Looping directly over a message's attachments can fail on a Claude Enterprise chat message that has none. The Claude Compliance API's Get chat messages endpoint gives each message its text content, then adds uploads, tool-generated files and artifacts when there are any. Uploads are typical of user messages, and artifacts are typical of assistant messages. The three arrays that list them can each be `null`, something the documented example doesn't show because it drops those fields:

```json
{ "files": null, "generated_files": null, "artifacts": null }
```

Check `files`, `generated_files` and `artifacts` for `null` before iterating.